A finance analyst named Dele wants to know which departments and cost centers have already had their Claude usage analyzed, so that he doesn't request the same work twice. So far he has been emailing each team lead.

The Compliance API holds this detail. At `GET /v1/compliance/activities`, the `claude_insights_report_triggered` activity describes the scope of each Smart Report, an aggregate analysis of the organization's usage. `scim_group_ids` lists the directory groups the report was scoped to, and it is empty when the report covers the whole organization. `scope_attribute` names the directory attribute used, either "department" or "cost_center", and it is unset when the report is not attribute-scoped. `scope_attribute_values` holds the selected values as the directory carries them, which is customer directory text. That array is empty when no attribute scope applies.

```json
{
  "scope_attribute": "department",
  "scope_attribute_values": ["Sales", "Support"]
}
```

This excerpt describes a report scoped to two departments.